Reaching Google Workspace data (Drive, Calendar, Gmail, Docs) from Claude Tag with a GCP service account calls for a user whom the service account impersonates through domain-wide delegation, which is configured in the Google Admin console. The admin identifies that user by email address when filling in the **Custom connector** form. The address goes in the field named **Subject**, which is marked optional but should be filled in for Workspace data.